`health.upstream_affects_readiness` (`CMA_HEALTH__UPSTREAM_AFFECTS_READINESS`) decides whether the readiness probe of a self-hosted Claude Managed Agents server answers `503` while the inference provider, where the server sends model calls, rejects the server's credential. It is `true` by default. A companion setting, `health.check_interval`, controls how often the credential is checked, with a default of `60s` and a minimum of `5s`. The following turns the `503` behavior off:

```yaml
health:
  upstream_affects_readiness: false
```